**What to ask the admin before signing in**

A contractor has just joined a museum's web team to build an exhibit guide. His contact writes, "You're all set up on AWS for Claude," and adds nothing else. He wants to send one message that collects everything, rather than four follow-ups.

He'll be using Claude in Amazon Bedrock and signing in through IAM Identity Center, AWS's service for signing in. He should ask the AWS admin for four details:

- the AWS account to use
- the name of the role, meaning the set of permissions he signs in as
- the IAM Identity Center start URL, the web address where he signs in
- the AWS Region that hosts IAM Identity Center (a Region is one of the places where AWS runs its services)

With these, he can run `aws configure sso` in the AWS CLI, entering the start URL and Region, then picking the account and role.